A developer who has already built Agent Skills code in C# and turns to programmatic tool calling on the Claude API will meet a different code execution class. Agent Skills goes with `CodeExecutionTool20260521`, which is not the class named for this feature. Programmatic tool calling is non-beta, is sent through `client.Messages.*`, and is assembled from `ToolResultBlockParam`, `ContentBlockParam` and the class `CodeExecutionTool20260120`.